**Workshop handout: building a board-game rules helper on the Claude API (February 2026 session)**

**Step 1: open the Claude Console.** Go to `platform.claude.com`. Older tutorials give `console.anthropic.com`; that address began redirecting automatically on January 12, 2026, when the Console moved as part of the Claude brand consolidation, and existing links continued to work.

**Step 2: turn rulebooks into structured data.** Use structured outputs, which guarantee that Claude's response conforms to your schema. We use Claude Haiku 4.5, which gained support on December 4, 2025. The feature came out of beta on the Claude API on January 29, 2026 for Claude Haiku 4.5, Claude Sonnet 4.5 and Claude Opus 4.5, so any of the three works for this exercise. That release also widened schema support, improved grammar compilation latency and simplified the integration path. Put your format under `output_config.format`; no beta header is needed on the Claude API.

**Step 3: keep a long game night's chat manageable.** Compaction replaces accumulated context with a summary. Pick the variant that matches your setup:

- *You write Python or TypeScript and use `tool_runner`.* Client-side compaction has been in those two SDKs since November 24, 2025. It manages conversation context automatically through summarization when `tool_runner` is used.
- *You want the server to do it.* The compaction API provides server-side summarization for effectively infinite conversations. It launched on February 5, 2026 as a beta, available on Claude Opus 4.6, so this branch of the exercise uses that model for the chat.

**Check before you leave.** State which of your two compaction options was in beta at launch and which depends on the SDK language.